Someone using the Claude for Manufacturing plugin who says "we found bad parts" or "the inspector rejected this lot" does not need to name a skill. Those phrases, along with "a customer is complaining about a part," "raise an NCR" and "write up this nonconformance," are listed triggers for one skill. So is asking to close a particular nonconformance report by its reference, as in "close NCR-2026-0141." The skill they all lead to in Anthropic's plugin is `ncr-writeup`.